The preferences file of the daily-brief quickstart (a Claude Managed Agents example in anthropics/claude-quickstarts) is read by the agent at the start of every run. The agent, which posts a weekday brief to Slack, has no ability to edit it. Changes come from the user, who edits the file either in the Console or with `scripts/seed-preferences.sh`. Whichever route is used, the next run follows the change.